**The client name and fingerprint at the top of Claude Code's system prompt**

Anyone inspecting Claude Code's requests at a gateway will find a brief entry ahead of the rest of the system prompt, giving the client's name and version along with a conversation-derived fingerprint. First-party prompt caching is unaffected by it, because `api.anthropic.com` removes it before processing, provided it arrives unchanged and in first position among the system blocks. This entry is Claude Code's attribution block.